The path `/v1/messages` is the sole endpoint listed as applicable for the data handling statuses of Claude's Messages API. Two statuses attach to it. Zero data retention (ZDR) is "Eligible", though restrictions apply to Covered Models, and it concerns standard API calls for generating Claude responses. HIPAA is also "Eligible", and that entry comes with no added details.